**Getting personal Outlook and OneDrive into Claude on a phone**

To use your personal Microsoft email and files in Claude for iOS or Claude for Android, start in Claude on the web, because that is where the personal account type is chosen. Locate Microsoft 365 in the list, click "Connect," select "Personal account," and complete the sign-in. The mobile apps can then use the Microsoft 365 connector too. This path is open on Free, Pro, Max and Ultra plans.